The `id` attributes of `anthropic_beta_agent` and `anthropic_beta_environment` are what a Terraform configuration hands over to the code that runs Claude Managed Agents sessions. For an agent named `assistant` and an environment named `dev`:

```hcl
output "agent_id" { value = anthropic_beta_agent.assistant.id }
output "environment_id" { value = anthropic_beta_environment.dev.id }
```

The handover is needed because Anthropic's provider, which is in beta, never creates a session. Either the application starts one, or a deployment does so on its schedule.